**I'm new to this and only want the image zoom tool from the Claude Cookbook, not the whole notebook. Can I grab that part alone, and what do I install?**

You can. The notebook cell that defines the zoom tool, which crops and magnifies an image region at Claude's request, is self-contained. It holds both the tool's schema and its implementation, needs no other cells, and can be copied directly into your Python project. It requires only Pillow, plus the anthropic SDK for its type annotations. Its imports are:

```python
import base64
import math
from io import BytesIO
from anthropic.types import ImageBlockParam, TextBlockParam, ToolParam
from PIL import Image as PILImage
```

Check the image limits after copying. `MAX_EDGE = 2576` and `MAX_TOKENS = 4784` suit high-resolution-tier models such as claude-fable-5, while standard-tier models need 1568 for both.